A developer of a recipe-suggestion app wraps every Claude call in a hand-written loop that catches any exception and tries again. During a rough patch, the logs show far more attempts than the loop should produce.

The extra attempts come from the Anthropic Python SDK itself. Out of the box, it repeats a failed request up to two more times, so one call such as `client.messages.create(...)` can make three attempts in total. The failures that qualify are:

- connection errors
- timeouts
- 408 Request Timeout
- 409 Conflict
- 429 Too Many Requests
- 5xx server errors

For these cases the developer can delete the home-made loop and rely on the default. If the app needs a different count, the `max_retries` option sets it, as in `Anthropic(max_retries=5)`. Its default value is 2.